# How to Work Through Automated Test Results with testdino-runs

This procedure follows the preferred flow of testdino-runs, a skill in the TestDino plugin hosted in the GitHub repository anthropics/claude-plugins-community. The skill guides Claude when a user wants to look into automated test runs, get a list of failed or flaky tests, filter runs, or debug a failing testcase against its history. Each step names a TestDino tool.

1. **Establish the project.** Call `health` if `projectId`, the identifier of the TestDino project, is not known.
2. **Find the run.** Use `list_testruns` to locate the relevant run.
3. **Open the run.** Use `get_run_details` for one specific run.
4. **Analyze failures.** Use `list_testcase` or `get_testcase_details` when deeper failure analysis is needed.
5. **Bring in history.** Use `debug_testcase` when the user wants historical debugging context for a failing test.

Step 2 comes with a stated condition. The skill tells Claude to use `list_testruns` first when the user does not already know the exact run ID or counter. A user who asks about "the failed run on my branch" has given neither value, so the search comes before any request for details of a single run.

Filters narrow what is being looked for. The skill lists nine common ones, which it takes from the TestDino docs: branch, time interval, author, commit, environment, status, browser, error category and tags. A request that names a branch and asks only for failures corresponds to two of them, branch and status.

Steps 1 and 5 are both conditional: the first depends on a missing `projectId`, and the last depends on the user wanting historical context.